Translating Security posture labels into feed values takes four rows but only three strings. In the Activity Feed of Anthropic's Compliance API, an attestation of Accepted risk appears as `accepted_risk`, and a control attested as Failed appears as `control_failed`. Completed appears as `completed`, and so does Reviewed on an information-only control. The kind of control (automatic, manual, or information-only) is not recorded anywhere in the feed. These strings are the values of `status` on `org_security_control_attestation_updated` activities.